A high school robotics coach launches a voice assistant example on the club's laptop, and it stops with a message saying a key is missing, though she is sure she pasted it somewhere.

In the ElevenLabs <> Claude cookbook from the claude-cookbooks repository, this appears as `AssertionError: ELEVENLABS_API_KEY is not set` or `AssertionError: ANTHROPIC_API_KEY is not set`. The keys belong in a file named `.env`, so the first of the cookbook's four checks is that the example file was copied:

```bash
cp .env.example .env
```

Next, she edits `.env` and ensures both API keys are set correctly. Third, she looks for typos or extra spaces in the keys. Last, she confirms that the ElevenLabs key has the required permissions: text to speech, speech to text, read access on voices, and read access on models.